**Planning a rollout of self-hosted Claude Managed Agents behind an Entra-protected gateway. Which identity gets the token, and does the order of setup matter?**

With `inference.credentials.supplier: azure`, the Microsoft Entra ID token for your model gateway is issued to the server's own Azure identity. Set that identity up the same way as for Microsoft Entra ID under the Microsoft Foundry provider.

Order matters if the gateway's app registration requires an app role. Assign the role to the server's identity before you start the server. An assignment made later takes effect only when the server gets another token, so it doesn't apply to a token that the server already holds.